**What does "publishing" a Claude plugin to my organization actually do?**

*I keep hearing that I should publish my plugin internally. Where does it end up, and is everybody allowed to do that?*

Publishing places your plugin in your organization's library. From there, an Owner decides who can find it and install it. The feature is available on Claude Team and Enterprise plans, but being on one of those plans isn't enough by itself. Whether you can publish depends on the **Publishing** setting that an Owner has chosen for your organization, which is **Requires review**, **Open**, or **Off**. Under **Off**, the organization doesn't accept plugins from members.